A release manager at a retailer merged changes to the repository behind her team's Plugins and wants to see how the latest pull from that repository went. The `sync_status` attribute of the `anthropic_beta_plugin_marketplace` data source, in the Anthropic Terraform provider (public beta), reports the outcome of a plugin marketplace's most recent synchronization. Its named values are `success`, `in_progress`, `failed_content`, `failed_transient`, `failed_auth` and `failed_limits`.

```hcl
data "anthropic_beta_plugin_marketplace" "team" {
  marketplace_id = var.marketplace_id
}

output "sync_status" {
  value = data.anthropic_beta_plugin_marketplace.team.sync_status
}
```

A null result is also meaningful. The attribute stays null until a synchronization is first attempted. For that reason it is always null for a `manual` plugin marketplace, which is one whose Plugins are uploaded and not synchronized from a Git repository.